A student intern names his plugin `CORP` to avoid clashing with his employer's MCP server `corp`, and is surprised that the capitals don't help.

At `tool.register`, Claude Code's sec-default mod compares names folded, as a model reads them. First, every character outside letters, digits, `-` and `_` becomes `_`, with nothing normalized. Then the name goes to lower case, and every run of `-` and `_` becomes one `_`. A plugin the organization seats counts under its name both composed and decomposed, since the engine spells its tools from its manifest's own form.

For plugins a person installs, the mod refuses one named as the server in any case or with other separators, one whose name and tool together spell the server's name, and one whose tool's own name folds to nothing. The intern's plugin falls under the first case.